# Decision guide: choosing keywords for an MCP tool's `inputSchema`

A Model Context Protocol (MCP) tool describes its arguments in `inputSchema`. Proposal SEP-2106 (created 2026-01-06, Final) gives that field the following TypeScript type:

```typescript
inputSchema: {
  $schema?: string;
  type: "object";
  [key: string]: unknown;
};
```

The earlier type was `{ type: "object"; properties?: { [key: string]: object }; required?: string[]; }`. The new index signature, `[key: string]: unknown`, is what admits further JSON Schema 2020-12 keywords. Which ones to use depends on the arguments.

**When the arguments are a fixed set of fields,** `properties` and `required` remain valid choices.

**When the caller picks between alternative argument shapes,** a composition keyword fits. SEP-2106 enables `anyOf`, `oneOf`, `allOf` and `not`. A tool that finds a record from either its ID or its name can use `oneOf`:

```json
{
  "type": "object",
  "oneOf": [
    { "properties": { "id": { "type": "string" } }, "required": ["id"] },
    { "properties": { "name": { "type": "string" } }, "required": ["name"] }
  ]
}
```

**When a rule applies only under a condition,** the proposal allows conditional schemas built from `if`, `then` and `else`.

**When one part of the schema should refer to another definition,** the reference keywords `$ref` and `$defs` are available.

**When none of these groups covers the need,** any other valid JSON Schema 2020-12 keyword is accepted.

In every case `type: "object"` has to be present, since tool arguments are always objects. The keywords above accompany that declaration and do not replace it. SEP-2106 preserves the design as accepted and does not reflect later protocol changes, so the current MCP specification and its changelog settle what a server must do.